A veterinary clinic is planning two features on the Claude API. The first is a single function that books a vaccination slot, and it crashes whenever the pet's weight arrives as text. The second is a longer assistant that checks the calendar, reserves an exam room and orders supplies in sequence.

Strict tool use covers both, and these are its two common use cases. For a lone tool, setting `"strict": true` at the top level of the definition, alongside `name`, `description` and `input_schema`, makes the parameters match the JSON Schema exactly. For a multistep agent, the same flag on each of several tools gives guaranteed parameters at every step. With a model such as `claude-opus-5-6`, the guarantee holds when the stop reason is `tool_use`, so the clinic's code checks that value before it acts on a call.